Being able to launch agent sessions today does not mean every capability is switched on. An organization without HIPAA readiness enabled can use Claude Managed Agents (beta) with cloud or self-hosted sandboxes and never file an application, yet two features still have to be requested. Those two are MCP tunnels and dreaming, both in a narrower research preview. A project that plans to use either one should ask for access through https://claude.com/form/claude-managed-agents.